**An add-on that lives online**

Aiko, a freelance developer, finds a useful Claude Code add-on in a remote repository and a second one in a marketplace. She wants both in the agent that she is building with the Claude Agent SDK, and her first idea is to paste the repository's web address into her configuration.

The Agent SDK does not load plugins that way. Plugins are packages of skills, agents, hooks and MCP servers, and the SDK's `plugins` option takes local file system paths, with `"local"` as the only accepted `type`. A plugin distributed through a marketplace or a remote repository has to be downloaded first. Aiko then provides the path of the local directory. After saving one of them to `/home/user/plugins/my-plugin`, she configures the Python Agent SDK like this:

```python
from claude_agent_sdk import ClaudeAgentOptions

options = ClaudeAgentOptions(
    plugins=[{"type": "local", "path": "/home/user/plugins/my-plugin"}]
)
```